**Our plugin list shows `null` descriptions everywhere and archive downloads return 400. We use our own encryption key. Related?**

Probably. Look at `error.details.error_code` on that 400. The Claude Enterprise Plugins API uses two codes to say that your organization's customer-managed encryption key is unavailable: `cmek_key_disabled` and `cmek_key_network_blocked`. Both come with status 400.

While the key is unavailable, archive downloads, plugin creates, version creates, and served-version changes return one of those codes, and they can also return 503. Reads and lists normally still succeed, but five encrypted fields come back as `null`: `display_name`, `description`, `manifest_version`, `release_notes`, and `components`. Installation settings work normally. Restoring the key clears all of this.